**Worked example: a budgeted research session with a live view**

A developer builds a dashboard on Claude Managed Agents (beta, `anthropic-beta: managed-agents-2026-04-01`) that shows a long research session and controls its spending.

At creation, `POST /v1/sessions` includes a `budget`, the cap on the session's cost, with an amount of "500". Amounts are in cents, so the cap is $5. Creation is the only moment to introduce a budget, since a session that starts without one can never gain one.

The backend submits the research question as a user message through SendEvents, `POST /v1/sessions/{session_id}/events`. The dashboard holds an SSE connection to StreamEvents and asks for previews of thinking:

```
GET /v1/sessions/{session_id}/events/stream?event_deltas[]=agent.thinking
```

That optional parameter turns on live-preview `event_start` and `event_delta` events. The value `agent.message` does the same for messages. A separate reporting script needs no stream, so it polls ListEvents, `GET /v1/sessions/{session_id}/events`, and reads the pages.

Suppose the session has consumed $3 of list cost. Through UpdateSession, `POST /v1/sessions/{session_id}`, the developer has these options:

| New cap | Allowed? | Reason |
| --- | --- | --- |
| $8 | Yes | A cap can go up. |
| $4 | Yes | A cap can go down while it exceeds $3. |
| $3 | No | The value must exceed the consumed cost, not equal it. |
| `null` | Yes | This removes the budget for good. |

The developer picks $8. Sending `null` would have left that session uncapped, with no way to restore a budget.